A developer building a translation-review tool wants each customer's workspace to exist as soon as they open a project, but nothing should run until they upload a draft. Claude Managed Agents handles this directly. A session is a stateful interaction with a pre-created agent, and creating one without the `initial_events` field registers it in `idle` status and starts no work. The sandbox where the agent's tools execute is provisioned only when the session first needs it.

```python
session = client.beta.sessions.create(
    agent=AGENT_ID,
    environment_id=ENVIRONMENT_ID,
)
```

If the developer's Python code builds the event list dynamically and it sometimes comes out empty, no special branch is needed: `initial_events=[]` is equivalent to omitting the field. When the draft arrives, a `user.message` event sent to the idle session gives the agent its input.